An events company is reusing last spring's conference channel in Slack for a new client. Claude keeps drawing on old venue notes and schedules there, and the Owner wants a clean slate for that one channel without touching the rest of the workspace.

In Claude Tag, each channel's settings live in a scope, and removing the scope deletes that channel's data recorded so far. In the Claude Tag admin settings, the Owner opens the channel from the **Channels** tab under **Claude's access**, then selects **Remove this scope** in the page's **⋯** menu, if the menu lists it.

The removal covers the channel's sessions and transcripts, including threads in progress, along with its memory, routines, and published artifacts. The Slack channel itself is unchanged. Where Claude is still enabled for the workspace, it stays in the channel and starts fresh when tagged again. Running `/remove @Claude` first stops it as well.